The tax-season-organizer skill in Anthropic's small-business plugin specifies how Claude should report a missed quarterly estimated tax payment. Claude is to state the amount and the date instead of giving a vague warning; the skill's sample wording is "Q2 was due June 16 and I don't see a payment against it." The output should then carry one line for what is late and a separate line for the next scheduled payment, on the reasoning that these are two decisions and need two figures.